Olu, an operations analyst, has a Monday report that runs on a schedule in Claude Desktop and a second job that he switched off last quarter. His company is moving the app from a cloud provider to Claude Enterprise, and he has started writing down both so he can rebuild them.

He can mostly skip that. Scheduled tasks migrate automatically and keep their state, so the Monday report arrives on and the other job arrives off. The exception is a scheduled Code task in a folder that Claude Code doesn't trust, which doesn't migrate.

One change can follow the migration: some scheduled tasks in the Claude tab can move to the cloud. Claude Desktop can do this for tasks that are on when the user can run tasks in the cloud, for example because **Chat and Cowork unified** is on.